The `title` and `url` values in a `browser_state` block, the tab report for the Claude API's browser use tool (`browser_toolset_20260801`), originate from the webpage and are rendered into text that Claude reads. That makes them a prompt-injection surface. Tab URLs are rendered verbatim by the API, so sanitize page-supplied URLs before you populate the `tabs` array. The API does enforce length and character limits on these fields, such as a 4,096-character maximum, but those limits are a minimum and not a defense.